**What does "not eligible for ZDR" mean for these sessions?**

*I'm studying how Claude Platform features handle data. Where do memory stores in self-hosted sandboxes land on zero data retention, and what persists?*

They follow Claude Managed Agents, the beta API they belong to: not eligible for zero data retention (ZDR). There is one exception, which is self-hosted Managed Agents under Legacy ZDR. Outside that arrangement, running the sandbox on your own host doesn't make the feature eligible.

As for what persists, Managed Agents sessions are stateful resources. A session's transcript stays until you delete it, so removal is an action you take yourself. The status applies to the `/v1/agents`, `/v1/sessions` and `/v1/environments` endpoints.